**Q: Fields in a Managed Agents memory store resource object?**

The resource object is the JSON that attaches a memory store, a persistent store that an agent reads and writes across sessions, to a Claude Managed Agents session. It sets `type` to `memory_store` and identifies the store with `memory_store_id`. Two more fields are optional: `prompt` and `access`.

```json
{"type":"memory_store","memory_store_id":"<id>","prompt":"...","access":"read_write"}
```

Anthropic's "Agents that remember" workshop from Code with Claude 2026 fills in all four fields. It sets `access` to `read_write` and uses `prompt` to tell the agent to track sessions attended, resource links mentioned and anything flagged for follow-up. The object is passed through the `--resource` flag of `ant beta:sessions create`.